**Is "How Cursor is pioneering new coding frontiers with Claude Opus 4" a live event I need to register for ahead of time?**

It's an on-demand webinar, listed among the webinars in the resources section of claude.com, so you aren't tied to a live date. The listing presents it as a technical deep dive, and it has three featured speakers from two companies. Anthropic is represented by Dianne Penn, Head of Product Management (Research), and David Hershey, Member of Technical Staff. Cursor is represented by Aman Sanger, its Co-Founder and CTO.